Customers of a home appliance maker sometimes step away in the middle of a support session to look at their machine, and the developer, Olu, wants a toggle that halts the shared view and brings it back later. The Zoom Cobrowse SDK has a pair of methods for this, listed in the API reference of the Zoom plugin in Anthropic's knowledge-work-plugins repository. `pause()` pauses screen sharing and `resume()` resumes it:

```javascript
cobrowse.pause();
cobrowse.resume();
```

Both are called on the `cobrowse` object created with `new ZoomCobrowse(config)`, and neither takes arguments. The reference shows them without `await`, unlike `startSession()` and `endSession()`, which it shows awaited. Olu's toggle calls `cobrowse.pause()` on the first press and `cobrowse.resume()` on the second.